Before Claude can answer questions from a dataset through retrieval-augmented generation (RAG), the data has to be searchable. One way to get there starts by embedding the dataset with Voyage AI's embedding model. The resulting vectors are then uploaded to a Pinecone index. When a question arrives, relevant information is retrieved from that vector database, and in the final step Claude answers using it. This four-step sequence of embed, upload, retrieve and answer is the outline of the February 2024 Claude Cookbook Python notebook "Retrieval-augmented generation using Pinecone".